**`client.beta.files.upload` and session `resources`**

`client.beta.files.upload` sends a dataset to the Files API (in beta) from Python and returns an object with an `id`. The `resources` list of a Claude Managed Agents session then mounts that file at `mount_path`, which is an absolute path inside the container.

```python
with DATA_PATH.open("rb") as f:
    dataset = client.beta.files.upload(file=(DATA_PATH.name, f, "text/csv"))

session = client.beta.sessions.create(
    environment_id=env.id,
    agent={"type": "agent", "id": agent.id, "version": agent.version},
    resources=[{"type": "file", "file_id": dataset.id,
                "mount_path": f"/mnt/session/uploads/{DATA_PATH.name}"}],
    title="Sales analysis",
)
```